A missing Design system entry in Claude's + menu has different causes depending on the plan. Free accounts never have it, since the beta is limited to Pro, Max, Ultra, Team and Enterprise. Enterprise members may be outside the groups to which an owner has restricted design systems. On both Team and Enterprise, the feature may simply be off, which is its starting state on Enterprise. The switch for it is the Design systems template, and an owner enables it in Organization settings > Artifacts.